**Approval settings travel with the tools**

Wherever tools are defined, the approval requirement has to be written alongside them. Claude Managed Agents on Amazon Bedrock, a beta, has two such places to cover for a new agent. The first is the agent's creation request. The second is any session that overrides the agent's tools, because what the session sends takes the place of the agent's tools. In both, the toolset's default policy and any `configs` entry with a different policy get this value:

```json
{"type": "always_ask"}
```